Responding to a compromised MCP tunnel is the second stage for certain leaks on a Claude Enterprise research preview tunnel, specifically one whose page says "Use connect tokens for this tunnel" or shows a **Beta token**. It applies when a cluster, a host or an Owner's account could be exposed. The first stage is for an Owner to revoke each active Tunnels API key. The compromise procedure contains the check of each tunnel as one of its own parts.